A veterinary software vendor is listing every operation its desktop robot must support and expects one big command with a field naming the operation.

The computer use toolset on the Claude API is shaped differently. One `{"type": "computer_toolset_20260801"}` entry gives Claude Opus 5.5 17 member tools: `screenshot`, `zoom`, `left_click`, `right_click`, `middle_click`, `double_click`, `triple_click`, `left_click_drag`, `mouse_move`, `left_mouse_down`, `left_mouse_up`, `cursor_position`, `scroll`, `type`, `key`, `hold_key`, and `wait`. Each call is a `tool_use` block whose `name` is the member and which carries `"toolset_name": "computer"`. Its `input` has only that member's parameters and no `action` field:

```json
{
  "type": "tool_use",
  "id": "toolu_...",
  "name": "cursor_position",
  "toolset_name": "computer",
  "input": {}
}
```

Claude Opus 4.7, Opus 4.6, Sonnet 4.6, and Opus 4.5 support computer use only through the earlier `computer_20251124` version, which needs a beta header. The tool isn't currently available in Claude Managed Agents.